Turning a retailer on or off for a Subtotal account, and deciding who gets to see it in Subtotal Link, can be done from Claude. So can checking the current state: the list of enabled retailers is available along with the Subtotal Link URL for each. These retailer controls belong to Subtotal: For Brands, the plugin that Subtotal users can add from the Claude marketplace.